The employment/HR tech overlay in the launch-review skill of Anthropic's product-legal plugin (claude-for-legal repository) names the regimes Claude is to surface for launches in that sector. It lists Title VII, EEOC guidance on AI in hiring, the ADA, and state AI-hiring laws (IL AIVIA, NYC Local Law 144, and CA / CO / UT / NJ analogs under consideration or enacted). It adds state biometric laws (IL BIPA, TX / WA analogs) for video-interview and keystroke products, and FCRA for background or verification products.